**Two permission options with similar names: which does what?**

*Hi! I'm reading through `ClaudeAgentOptions` in the Python Agent SDK and see `permission_mode` and `permission_prompt_tool_name`. Are they two ways of setting the same thing?*

They are separate settings. `permission_mode` (`PermissionMode | None`) chooses the permission mode for tool usage, for example `"acceptEdits"`. `permission_prompt_tool_name` (`str | None`) holds the name of the MCP tool that is used for permission prompts. Both default to `None`.

```python
from claude_agent_sdk import ClaudeAgentOptions

options = ClaudeAgentOptions(permission_mode="acceptEdits")
```

Set the first when you want to pick a mode for the session, and the second when you want to name an MCP tool for permission prompts. Calls that `permission_mode` auto-approves don't reach a `can_use_tool` permission callback.